A setting held in a network proxy or device management tool is beyond what the Claude Enterprise security center can check. For controls like these, a person can record the control's current state, accept a risk, or flag an issue, all in one place, and the page then shows who did it and when. This capability is called attestation.